**Q: I'm new to this and keep seeing the phrase "Naive RAG". What does it actually involve?**

It's an industry nickname for a basic retrieval augmented generation (RAG) pipeline, the bare-bones way to let Claude answer from your own documents. The Claude Cookbook's RAG guide, published July 2, 2024, calls it Level 1 and describes three steps:

1. Chunk the documents by heading, so that each chunk contains only the content of one subheading.
2. Embed each document, which turns its text into a numeric vector.
3. Use cosine similarity, a measure of how close two vectors are, to retrieve the documents needed to answer the query.

The guide treats this pipeline as its starting point, then improves on it with summary indexing and re-ranking with Claude.